# Five fetch kinds compared

Each federal dataset used by the fraud-detection skill (healthcare plugin, GitHub repository anthropics/healthcare) is labelled with a `kind`, which reflects how the data is retrieved. One example of each shows the differences.

| kind | Example | Detector use | Cadence |
|---|---|---|---|
| `csv` | `leie` | D3, D10 | monthly |
| `zip` | `aoc` | D3 | quarterly |
| `mcd-coverage` | `article_x_*`, `lcd*`, `ncd_*` | D4 | rolling |
| `pdf` | `policy/mln1783722.txt`, `policy/ncci-policy-ch1.txt` | D2 adjudication | static |
| `cms-catalog` | `opt_out` | D14 | quarterly |

**`csv`.** The OIG exclusions list has a stable address, `oig.hhs.gov/exclusions/downloadables/UPDATED.csv`.

**`zip`.** The `aoc` table pairs add-on codes with their primary codes. CMS puts a date at the end of its filename, and the file is fixed-width, so it is preprocessed.

**`mcd-coverage`.** Articles, LCDs and NCDs from the Medicare Coverage Database relate HCPCS codes to ICD-10 codes. They arrive as a zip inside a zip, in three exports:

```
downloads.cms.gov/medicare-coverage-database/downloads/exports/{current_article,all_lcd,ncd}.zip
```

**`pdf`.** The MLN document on modifier 59 and NCCI Chapter 1 are prose, taken from `cms.gov/files/document/<slug>.pdf`. Although their cadence is static, these documents are occasionally renumbered.

**`cms-catalog`.** For this kind the skill's `REFERENCE-DATA.md` forbids a hardcoded download URL. The address is resolved from `https://data.cms.gov/data.json` by matching the dataset title with a regex and taking the latest CSV `distribution`. The catalog always lists the current release path, even after CMS rotates the GUID.